**How can I tell if Claude is really picking up the skill I uploaded? It seems to ignore it half the time.**

Check Claude's thinking. With the custom skill turned on in claude.ai or the Claude desktop app, send several prompts that ought to trigger it, then read the thinking for each one to confirm that Claude loads the skill.

When Claude skips the skill on a request where you expected it, the thing to revise is the `description` field in the frontmatter of `SKILL.md`. Claude loads a skill when a task matches that description. Adjust the wording, try your prompts again, and keep iterating until the skill loads for the requests it was written for.